Agent Skills on the Claude API are limited to pre-installed packages. Skills, which package instructions and optional scripts for Claude, cannot install anything new while they execute on this surface, so their dependencies must come from the pre-configured set. The documentation for the code execution tool lists the packages that are available. An author can compare a script's imports against that list before relying on them.